**Worked example: who gets charts in Claude Code?**

Four developers notice that `cc-plugin-easel`, the built-in Claude Code mod that gives Claude a chart-drawing tool, shows up in `/plugin` for some people and not for others. (A mod is a plugin whose event handlers run inside Claude Code.) When the name is absent, the session may fail one of the mod's requirements. Three of those requirements are a claude.ai subscription sign-in, a recent enough version and a supported platform, so the group checks each person against them.

**Priya** uses macOS, signs in through a Team plan, and runs v2.1.323. Her version clears the general minimum of v2.1.321, but Team and Enterprise need v2.1.326 or later. She has to update.

**Marco** also runs v2.1.323 on macOS, with a claude.ai subscription that is neither Team nor Enterprise. For him v2.1.321 is the floor, so he passes all three checks.

**Dana** has an Enterprise sign-in and v2.1.330, and she works inside WSL (Windows Subsystem for Linux). Her sign-in and version are fine. The platform is the obstacle: the charts mod needs macOS or Linux outside WSL, so a newer version won't help while she stays in WSL.

**Jun** runs v2.1.330 on a Linux workstation with no WSL involved, but isn't signed in with a claude.ai subscription. Version and platform both pass, and the sign-in requirement fails.

Priya needs a newer Claude Code, Dana needs a different platform, and Jun needs a claude.ai subscription sign-in. Marco meets all three of the requirements examined here, though these three aren't necessarily the only ones.